**What kinds of tools does the kit keep track of?**

Before approving a trial, an engineering manager named Hana wants a list of the kinds of systems that an incident assistant would be linked to and how each link is documented.

The `STACK.md` template in Anthropic's On-Call Kit (anthropics/oncall-kit) answers this. It lists eight capabilities, meaning kinds of tool named by function: `metrics`, `logs`, `pager`, `code`, `alert-channels`, `incidents`, `deploys` and `flags`. Each has one row in a table with four columns: Capability, Bound to, Probe result and Notes. A header line above the table records when the file was generated, for which channel, and what did the probing:

```
Generated: {{date}} · Channel: {{#channel}} · Probed by: oncall-setup

| Capability | Bound to | Probe result | Notes |
```

Hana can read down the Bound to column to see which connection fills each role.